A build engineer named Tomas wrote a small startup script for Claude Code. It does some setup, sends Claude Code off to run separately, and then exits. Each session it starts fails, and the session's row in agent view says the launcher `must exec, not daemonize`.

Tomas's script is configured through `CLAUDE_CODE_PROCESS_WRAPPER`, and Claude Code expects that launcher to replace itself with Claude Code. A launcher that starts but exits without doing so fails the session it was starting. Agent view shows the `must exec, not daemonize` report, followed by anything the launcher printed.

Two things must be true of the value. It has to be an absolute path, and it has to point to an executable that ends with this call:

```bash
exec "$@"
```

Tomas rewrites the script's ending so that this is its last step.